Hot-reload is one of the listed benefits of listeners in the email-agent demo of the anthropics/claude-agent-sdk-demos repository. Listeners are TypeScript files that respond to email events, and during development they reload when their files change. An example of such a file is the Finance Email Labeler at `agent/custom_scripts/listeners/finance-email-labeler.ts`.